**Q: A colleague kicked off our Germany expansion in the employment-legal plugin a while back. If I run the kickoff again, I assume it silently overwrites her tracker?**

It shouldn't. The `expansion-kickoff` skill in Anthropic's claude-for-legal employment-legal plugin instructs Claude to flag the situation when a tracker file for that country already exists at `~/.claude/plugins/config/claude-for-legal/employment-legal/expansion-[slug].yaml`. The message it specifies reads: "An expansion tracker for [country] already exists. Use `/employment-legal:expansion-update [country]` to update it, or confirm you want to start over." That leaves you two options: update the existing tracker with the update command, or explicitly confirm a fresh start.